Before writing any API code, a developer at an accounting practice started a spreadsheet of spelling variants for each integration that staff attach to Claude, planning to merge them with regular expressions. She has seen the same tool labeled with different capitalization, prefixes and suffixes.

The connector usage endpoint of the Claude Enterprise Analytics API, which gives adoption breakdowns for connectors in a Claude Enterprise organization, already does this merging. Connector names are normalized across sources. For example, `Atlassian MCP server`, `mcp-atlassian` and `atlassian_MCP` all appear as `atlassian`. Her report can group on the returned name without its own cleanup step. Any lookup table for icons or display titles should be keyed on the normalized form, such as `atlassian`, because a match against `Atlassian MCP server` will not find that row.